Dana handles technology for an advisory firm that uses many outside tools. She is tempted to wire every one of them into her fork of Claude for Financial Advisors now, in case a workflow needs them someday.

Anthropic's contributing guide for the plugin tells her to hold off. Links to third-party systems are called connectors, and the rule is to add one only when a skill, one of the plugin's workflows, actually reads from it. A tool that no skill uses stays out.

When a skill does need a new system, Dana has two files to touch. The connector is declared once in `.mcp.json`, and it is described in README.md. A pull request that changes `.mcp.json` also triggers the `check-mcp-urls` workflow, which probes every connector URL.